**`claudeCode.autosave`**

`claudeCode.autosave` is one of the permission and context settings of the Claude Code VS Code extension. With its default value of `true`, the extension saves files automatically before three of Claude's tools run: Read, Edit and Write. To change the behavior, search VS Code's settings for the full name `claudeCode.autosave` and turn it off or back on.